**What runs when no one picks a model for Slack sessions**

The product's default model is used when a channel, its workspace and the organization's Slack defaults all lack a model choice, and the value is then `null`. To pick one, supply a model ID or a line such as `opus`. It must fit within 128 characters and be something the organization can use with Claude Tag. The choice is the default for running sessions too, not just those started later. This is the `model` setting (`Model` in C#, Go and claude.ai) of the Claude Tag API, an Enterprise-only beta.